**Q: Need a long write-up from lots of sources, with citations. Can Claude do that?**

Yes, use Claude's research feature. Research can synthesize information across multiple sources with proper citations, and it produces a longer final report. Its sources can come from the web and from your integrations, and it is optimal for gathering that needs five or more tool calls (individual actions such as searches) over 1-3 minutes.

For a project like analyzing multiple scientific papers, you can combine research with extended thinking, Claude's capability for complex reasoning. Claude then plans its approach thoughtfully as well as carrying out the information gathering.